Writing a cache probe gives a developer prompt-caching measurements when no Claude API usage history is available to read. The probe is a scratch script: it sends one representative request twice, byte-identical, and prints the usage meters of both responses, so the second response shows whether anything was read from the cache. It is a live test. Every run spends real tokens and may execute the project's tools, so it should run only with approval to do so.